**Q: Our identity provider's TLS certificate comes from a private CA. Can Anthropic still fetch its keys, and can I set both a URL and pasted keys as a fallback?**

A private CA is supported, but the fallback is not. When you register a Workload Identity Federation (WIF) issuer, the `jwks` field controls how Anthropic obtains the public keys that verify JWT signatures. Its `type` is `discovery` (the default), `explicit_url` or `inline`. Each type has its own companion fields (`discovery_base`, `url` and `keys`, respectively), and they are mutually exclusive, so `url` and `keys` cannot be combined. Both `discovery` and `explicit_url` accept an optional `ca_cert_pem` string for an issuer that serves TLS from a private CA.